Two evals report the same gain for a new variant of a Claude-powered agent. In the first, a trace of tool calls shows what the agent did differently, or an artifact it wrote turns up being reused. The second offers a higher number and nothing to explain it, so the gain has no known cause and might not generalize. The first eval is the better one to hill-climb on, and the property it has is an inspectable mechanism.